# Stage by stage: a new idea moving through Aqua

This timeline follows a project that starts as an idea and passes through several items of Aqua, a plugin in the Claude plugin marketplace that runs the staged AQUA project workflow. The descriptions follow the plugin's listing.

**Entry.** The workflow is reached through `aqua`, its entry point and router. Saying "aqua" is one occasion for using it, and wanting to begin a new project from an idea is another; it is meant for further cases as well.

**Stage 1, `aqua-discover`.** Here the project gets its definition. The goal, the problem being solved and the users are captured first. The technology direction is settled afterward, either from the stack preferences that the user brings or through research into the options.

**Stage 2, `aqua-deploy`.** Containerization and deployment setup belong to this stage. It makes the decision on whether the app runs in Docker and the decisions on where and how it will be hosted. Access to the hosting accounts is also collected at this point.

**Stage 5, `aqua-agents`.** The project's subagents are created in this later stage. It designs a small team of agents and gives each one a single job, the skills that it uses and the tools that it may touch. The result is written to the project's `.claude/agents` location.